Knowing when to retry after a Zoom HTTP 429 depends on which limit was hit. A daily limit resets at the ISO 8601 datetime in `Retry-After`, and the example response is typed `Daily-limit`:

```
HTTP/1.1 429 Too Many Requests
X-RateLimit-Category: Heavy
X-RateLimit-Type: Daily-limit
X-RateLimit-Limit: 60000
X-RateLimit-Remaining: 0
Retry-After: 2025-01-20T00:00:00Z
```

A per-second limit, typed `QPS`, resets at the Unix timestamp in `X-RateLimit-Reset`, such as `1705312800`. Both examples come from "Rate Limiting Strategy", a page of the Zoom plugin in Anthropic's knowledge-work-plugins repository.